**How long a gateway spend cap block lasts**

To work out when access returns after a Claude apps gateway blocks you, check what reset information Claude Code shows. A stated time is the moment to wait for. A bare date like `resets Dec 1` means the cap resets at 00:00 UTC that day. Missing reset information has two possible causes: the operator set your cap at $0, or the gateway's version is older than v2.1.225. All three cases are forms of the gateway's `spend limit reached` message.